**A few lines that the language tutor's author never wrote**

Lucas builds a language-tutoring app whose pronunciation scoring takes minutes. Lessons run long, so he tracks remaining conversation space by adding up input tokens. After letting Claude wait for scores, he asks whether that sum still covers everything.

It may fall slightly short. The Claude API's async tools use a wait tool, declared as `{ "type": "wait_20261101", "name": "wait" }`. With that entry in `tools`, the API might add a short paragraph to the system prompt. The paragraph uses some of the context window but doesn't count toward input tokens, so Lucas leaves a little headroom.

The short text that the API adds to running results (`"status": "running"`) and late results (those sent afterward for the same call) does count toward input tokens. His application neither writes nor parses that text or the paragraph.